**Knowing when Claude Code has given up on an API request**

When an API request from Claude Code fails, Claude Code retries it internally. The signal that it has abandoned the request arrives afterward as one OpenTelemetry event per request, which means a monitoring backend can read that event as final for the request. The event is named `claude_code.api_error`, and the count of tries is recorded in its `attempt` attribute.